Slow code commonly traces back to a short list of patterns. Two of them concern the database: calls made inside loops, known as N+1 query problems, and inefficient queries that don't use indexes properly. Repeated operations that go uncached and redundant data processing are two more. Algorithmic bottlenecks complete the set, with nested loops that produce O(n²) complexity as the example. This list of common causes is Anthropic's, from its October 6, 2025 article "Optimize code performance quickly."